To give an AI agent a US or Canada phone number and look after it afterward, Claude can call tools named `buy_number`, `list_numbers`, `attach_number` and `detach_number`. Together they belong to a capability described as buying, listing, attaching and managing numbers in those two countries. That capability is the phone-number group of the AgentPhone connector in the Claude marketplace.